Reusing a Claude Platform workspace that already carries traffic has a cost when a company turns on Enterprise Frontier Safeguards (EFS) there. Some requests can fall outside the record of Anthropic personnel's access to covered data, and that gap can last the entire time those requests are retained. The record in question comes from Access Transparency, which EFS turns on for the workspace.